**Q: Does the order of fields in my Claude API response format matter for latency? The token count is identical either way.**

It matters for how soon the response becomes useful. Claude writes output tokens one at a time, so whatever sits at the top of the shape is written first. Put the item the user acts on in that position, and the earliest tokens are already useful.

Take an on-call assistant that returns a fix and an explanation. With the command to run listed first, an engineer watching a streamed reply can act while the explanation is still arriving. With the explanation first, the engineer waits through it. Reordering changes the output shape, so validate the new version on your eval, your scored set of test tasks.